For latency planning, a coding agent that asks a second model for guidance should allow for about one or two added frontier-model calls per task, each of which delays completion. Anthropic's internal agentic-coding benchmark supplies the counts: 1.35 calls received out of 1.39 requested per attempt with Claude Opus 5.5 as the working model, and about two per attempt in August 2026 with Claude Opus 5. These calls are advisor consultations, answered in both pairings by Claude Fable 5.1.